**Four questions an engineering lead asks before forking Claude for commerce**

Claude for commerce is an open-source blueprint for two agents on Claude: a shopping agent that customers use inside an app, and a merchant agent for the people running the store. It is a reference implementation to fork and adapt, not a supported product or hosted service.

*Our company runs Claude through Microsoft Foundry. Can we use it?*
Yes, with two of the three runtimes. The Messages API implementation and the Claude Agent SDK implementation both work against Microsoft Foundry, and also against the Claude API, Amazon Bedrock, Claude Models on Google Cloud (Google managed), or a gateway you operate yourself. The third implementation, on Claude Managed Agents, runs on the Claude API.

*Where do we point the code at our platform?*
Consult the deployment guide in the repository at https://github.com/anthropics/commerce-agents. For each of the three paths it shows the place where the platform is selected and the model ID format that the path expects. Check that format there instead of assuming that one ID works on every path.

*Do we have to write the integration unaided?*
No. A Claude Code plugin ships with the blueprint. It treats your clone of the repository as its reference and builds an agent against your own systems, so clone the repository first. The repository README explains how to install the plugin.

*How much must exist before we can show something?*
The shopping agent reaches your services through one backend interface that you implement over catalog, cart, preferences, order, policy, and fulfillment. A pilot does not need all of it: implementing search and product details and stubbing the rest is enough.